**Q: I recall someone at Anthropic saying J.Crew used one kind of model to build Style Advisor and another kind to run it. Am I remembering that correctly?**

You are. Paul Smith, Chief Commercial Officer of Anthropic, said this about Style Advisor, the AI stylist J.Crew launched on JCrew.com on November 12, 2026. In his words, J.Crew's team "used a frontier model to build the experience and faster, more efficient models to run it, so customers get quick answers that stay true to the brand's styling." In the project itself, Claude Fable 5.1 was used for planning and Claude Opus 5.5 for the prototype, while Claude Sonnet 5.5 and Claude Haiku 5.5 handle each conversation.